# How to write the delivery step of a Claude for Manufacturing skill

Each skill in the Claude for Manufacturing plugin has a SKILL.md file, and many skills end by rendering an HTML artifact. The shared file `shared/artifact-style.md` holds the visual system for those pages and sets out how a skill should use it.

1. **Keep the step to one line.** The wording is "Render the report using the house artifact style," with a link to `shared/artifact-style.md` written relative to the skill's own folder. The line also names the components that the skill uses.

2. **Leave the CSS where it is.** All CSS and component detail stays in the shared file, so the style rule does not make SKILL.md files grow.

3. **Use the house palette.** A skill does not invent colors of its own. It also adds no hero, no illustration and no marketing copy.

4. **Build both themes.** Dark mode may not be skipped, and the token structure is to be followed exactly. A bare `:root` carries the light values. A `prefers-color-scheme` query, guarded by `:not([data-theme="light"])`, handles the system preference. `:root[data-theme="dark"]` repeats the values, so an explicit toggle wins in either direction.

5. **Sign the page in the footer.** The footer is small and quiet, uses the `--text-xs` token, and gives the name of the generating skill. For the `data-consolidate` skill it looks like this:

```html
<footer class="page-footer">Generated by <strong>data-consolidate</strong> — Manufacturing</footer>
```